Approval doesn't guarantee that Claude stays on in every Slack channel once the organization's default is switched off. If Claude went quiet in an approved channel after that change, check whether the channel is shared across a Slack Enterprise Grid, because Claude Tag's off-by-default steps might disable Claude in such a channel. Those steps involve the beta Claude Tag API, available only to Claude Enterprise organizations. The Claude Tag documentation covers limiting shared Grid channels under the heading "Limit Claude Tag to specific channels."